**Aren't `compact_20260112` and `compaction` two names for one thing? I heard compaction is off-limits with async tools.**

**Answer:** They're distinct on the Claude Messages API. The `compaction` parameter is compaction on demand, and it returns a 400 error when `messages` has a running result (`status: "running"`) or a late result sent afterward for such a call. The `compact_20260112` edit is compaction at a token threshold, and it's supported with async tools, so that's the one to use.

Look at each `compaction` block before trimming history. When its `content` is `null`, no summary was generated. The API ignores such a block and nothing has been compacted, so keep the original messages. Keep them as well if an async call was still running at the block.